**Q: I lead a security team. Which security vendors have products in the Claude Marketplace, and what does each say it covers?**

Security products listed in the Claude Marketplace include Checkmarx, Chainguard and Cyera, and each listing describes a different focus. Checkmarx's listing offers Claude-powered agents built for security and engineering teams to find, prioritize and fix vulnerabilities faster. Chainguard's listing is about securing the software supply chain, and calls Chainguard "the trusted source for open source, built for engineers and AI agents." Cyera's listing says it secures AI agents from the data layer up, under the line "Trust everything your AI can see and do." These descriptions are the listings' own claims.